A developer calling Claude on Amazon Bedrock (`bedrock-runtime`) who needs on-demand tool discovery has to use the InvokeModel API, because the Converse API does not offer it. The capability in question is the tool search tool. Its supported platforms are Microsoft Foundry, both the Google managed and Anthropic managed forms of Claude Models on Google Cloud, Claude Platform on AWS, Amazon Bedrock and the Claude API.